**Comparison: audit, diagnosis and test in Pinterest Ads Optimizer - Automations.app**

Three skills in the Pinterest Ads Optimizer - Automations.app plugin, which is listed in the Claude marketplace on claude.com, deal with Pinterest Ads performance questions in different ways. The table sets out what the plugin's listing says about each.

| Skill | Action | Subject | Basis or scope |
|---|---|---|---|
| `pinterest-ads-campaign-audit` | Audits | Campaign and ad group performance | Measured against the business objective |
| `pinterest-ads-audience-placement` | Diagnoses | Audience and placement performance | Drawn from comparable ad group reporting |
| `pinterest-ads-ab-test` | Designs or interprets | A Pinterest Ads split test | Creative, targeting or optimization |

Ad groups appear in two of the descriptions, in different roles. For `pinterest-ads-campaign-audit`, ad group performance is one of the things under audit, alongside campaign performance, and the standard is the business objective. For `pinterest-ads-audience-placement`, ad group reporting is the evidence, and the thing being diagnosed is how audiences and placements perform. The listing specifies that this reporting is "comparable."

The skill `pinterest-ads-ab-test` differs from both because it centers on an experiment. A split test, or A/B test, compares variants, and the skill has two uses around one: it can design the test, or it can interpret it. Its three stated subjects are creative, targeting and optimization.

An advertiser asking whether campaigns serve the business objective is asking an audit question. One asking how audiences and placements perform across comparable ad groups has a diagnosis question, and one who wants to compare two creative approaches has a split test question.